ClickHouse, the database company, built its own AI agents into its product for teams to interact with directly, according to co-founder and CTO Alexey Milovidov. They include an agent in the SQL console and an AI SRE. In "The Claude Code guide for startups" (August 20, 2026), he said ClickHouse uses Claude Code to build and iterate on these agents, adding: "The tooling that powers our customers' AI experiences is, in part, built with AI."